Owen runs infrastructure for an insurance software team whose deployment jobs hold AWS credentials and no Anthropic API key. He needs one of those jobs to set up an environment for an agent.

Claude Platform on AWS offers the beta Create Environment endpoint at `https://aws-external-anthropic.$AWS_REGION.api.aws/v1/environments`. The POST is signed with AWS SigV4 (AWS request signing) instead of carrying an Anthropic API key. In curl, two options do the signing: `--aws-sigv4` names the region and `aws-external-anthropic`, and `--user` supplies the access key pair.

```bash
curl https://aws-external-anthropic.$AWS_REGION.api.aws/v1/environments \
    -H 'Content-Type: application/json' \
    -H 'anthropic-version: 2026-10-21' \
    -H 'anthropic-beta: managed-agents-2026-04-01' \
    --aws-sigv4 "aws:amz:$AWS_REGION:aws-external-anthropic" \
    --user "$AWS_ACCESS_KEY_ID:$AWS_SECRET_ACCESS_KEY" \
    -H "x-amz-security-token: $AWS_SESSION_TOKEN" \
    -H "anthropic-workspace-id: $ANTHROPIC_AWS_WORKSPACE_ID" \
    -d '{"name": "python-data-analysis", "config": {"type": "cloud"}}'
```

The region appears twice, once in the host name and once in the signing string, so Owen sets `AWS_REGION` once and both places pick it up.